**Where user profiles live when Claude runs on a cloud platform**

A user profile is a record of one end customer, such as a company that uses your product or buys API access from you. Requests that carry the profile's `uprof_` ID are attributed to that customer, so a safety enforcement action can apply to the customer instead of your whole organization. On the Claude API, profiles are managed through the `/v1/user_profiles` endpoints.

Amazon Bedrock, Vertex AI and Microsoft Foundry don't offer those endpoints. A developer who sends Claude traffic through one of these three platforms therefore can't register customers on the platform itself. The profiles are created in a separate place, and the choice depends on the platform:

| Platform that serves the requests | Organization that can hold the profiles |
| --- | --- |
| Amazon Bedrock | Claude API organization, or one on Claude Platform on AWS |
| Vertex AI | Claude API organization, or one on Claude Platform on AWS |
| Microsoft Foundry | Claude API organization |

Because the profiles sit in one place and the requests run in another, the two have to be connected. Before the first request with a profile ID goes out, link the cloud-side identity to the organization that holds the profiles. For Bedrock that identity is your AWS account, for Vertex AI it is your Google Cloud project, and for Foundry it is the organization that holds your Foundry resource.

Foundry carries one more condition: attribution with user profiles applies only to deployments hosted on Anthropic. Check how a Foundry deployment is hosted before planning to tag its traffic.